The kind of change determines how to ask for it. Nudging an element into alignment or resizing it is quick visual work, done by hand on the canvas. "Fix this button" or "adjust this spacing" concerns one component, so it belongs in an inline comment placed on that spot. "Add a settings panel on the right side" alters the structure, and requests like that, or ones needing context, go in chat. These are the three refinement methods in Claude Design.